**Two middleware layers both add caching to our Claude requests. Will they collide?**

*One layer puts `{"type": "ephemeral"}` on the final content block. Another team's layer now adds the same value at the top of the request body. I'm bracing for failures.*

With those values, nothing fails. The top-level `cache_control` field requests automatic caching, which targets the last cacheable block. When that last block already has an explicit `cache_control` with the same TTL (cache lifetime), automatic caching is a no-op. Both of your layers omit `ttl`, so both mean the 5-minute default.

The collision appears only if the lifetimes diverge. Should one team add `"ttl": "1h"` and the other not, the last block's TTL would differ from the top-level TTL, and the API would return a 400 error.